`warning`, `question`, and `response_requested` are the values of `kind.type` in a Safety Notice, a message from Anthropic in Enterprise Frontier Safeguards (beta). For `response_requested`, write the response file for the Safety Case, the investigation request concerned. For `question`, contact your Anthropic account team. The notice's `respond_by` field gives the time by which Anthropic asks for an answer, or `null`, and it doesn't extend the 7 calendar days to respond to a Safety Case.

```json
"kind": { "type": "response_requested" },
"respond_by": "2026-11-30T18:42:07Z"
```